A cardiology team will measure blood pressure at several visits and knows some participants will skip a few. They would rather use every reading they have than fill in the gaps. For missing data handling, protocol Section 9.4.10, Anthropic's clinical-trial-protocol skill for Claude Code offers MMRM, the Mixed Model for Repeated Measures, as one primary approach.

MMRM suits continuous endpoints with multiple timepoints, which matches this design. It includes all data without imputation, so no substitute values are created. It assumes that data are missing at random (MAR), meaning that missingness can be explained by the observed data. MMRM is not automatic: the skill has the primary approach chosen according to the endpoint and the study design, and the protocol must justify that choice by the expected missingness patterns and the literature.